`slideworks-deck` is the skill included in the Slideworks plugin for Claude. By its own description, it builds consulting-grade PowerPoint slides and decks, and it does so with the Slideworks connector. That connector picks curated layouts on the Slideworks master and renders them. The description also says when the skill applies: it is to be used whenever the user asks for a deck.